**Q: If the result's subtype is "success", the Claude Agent SDK run worked, right? That's the only thing I check.**

Not necessarily. A `ResultMessage` in the Claude Agent SDK can have subtype `"success"` while `is_error` is true, so checking the subtype alone can treat an error as valid output. Use three branches. In Python, inside your message loop:

```python
if isinstance(message, ResultMessage):
    if message.subtype == "success" and message.is_error:
        print(f"Error: {message.result}")
    elif message.subtype == "success":
        print(message.result)
    else:
        print(f"Stopped: {message.subtype}")
```

With `"success"` and `is_error` true, `message.result` holds the error text. With `"success"` and no error, `message.result` is the final output. Any other subtype means the run stopped. TypeScript uses the same fields, `message.subtype`, `message.is_error` and `message.result`, after checking `message.type === "result"`.